# Migration plan: from bearer tokens to SigV4 in PHP and Ruby on Amazon Bedrock

**Current state.** A PHP storefront and a Ruby job runner both call Claude Opus 4.8 on Amazon Bedrock's `bedrock-mantle` endpoint with the standard Anthropic SDK client. PHP's `Anthropic\Client` has `baseUrl` set to `https://bedrock-mantle.us-east-1.api.aws/anthropic` and a bearer token in `apiKey`. Ruby's `Anthropic::Client` holds the same two values in `base_url` and `api_key`, the spelling Python also uses (TypeScript writes `baseURL` and `apiKey`). The URL stops at `/anthropic` and omits `/v1/messages`.

**Why the client changes.** That arrangement accepts bearer tokens only. SigV4, the AWS request-signing scheme, requires a language-specific Mantle component: `MantleClient` in PHP and `Anthropic::BedrockMantleClient` in Ruby.

**PHP target.**

```php
use Anthropic\Bedrock\MantleClient;

$client = new MantleClient(awsRegion: 'us-east-1');
$message = $client->messages->create(
    model: 'anthropic.claude-opus-4-8',
    maxTokens: 1024,
    messages: [['role' => 'user', 'content' => 'Describe this product.']],
);
echo array_find($message->content, fn ($block) => $block->type === 'text')->text;
```

**Ruby target.**

```ruby
require "anthropic"

client = Anthropic::BedrockMantleClient.new(aws_region: "us-east-1")
message = client.messages.create(
  model: "anthropic.claude-opus-4-8",
  max_tokens: 1024,
  messages: [{role: "user", content: "Describe this product."}]
)
text_block = message.content.grep(Anthropic::Models::TextBlock).first
puts text_block.text if text_block
```

**Cutover check.** Neither constructor above receives credentials, so the environment decides. `AWS_BEARER_TOKEN_BEDROCK` outranks the AWS credential chain, so remove it wherever the access keys should be used.

**Later phases.** Services in other languages follow the same swap, using `AnthropicBedrockMantleClient` (C#), `bedrock.NewMantleClient()` (Go), `BedrockMantleBackend` (Java) or `bedrock_mantle::Client` (Rust).